# Self-test: Resumable Messages scenarios

Each scenario uses Resumable Messages, the Claude Platform beta (header `resumption-2026-10-08`) that continues a stopped turn by means of a resumption token.

**1.** A Go service receives a `pause_turn` stop. How does it recognize that no token was issued?

*Answer:* It reads `StopDetails`, finds `Resumption`, and sees the type `unavailable`. C# uses the same two names, while Java and PHP use `stopDetails`. On the wire the fields are `stop_details` and `resumption`. The same marker appears on tokenless `max_tokens` and `server_timeout` stops.

**2.** A request defines a strict tool. At which points can it pause?

*Answer:* Only directly after a server tool call or a server tool result. Requests with an output format share that limit, as do requests to a model that can't continue an incomplete block and some requests that set `stop_sequences`.

**3.** A nightly Amazon Bedrock batch inference job wants to resume its long turns. Will it work?

*Answer:* No. On `bedrock-mantle` and `bedrock-runtime`, a batch inference request isn't given a token and can't send one.

**4.** Does enabling Resumable Messages on Amazon Bedrock make message threads available, and who may use a Bedrock token?

*Answer:* Threads remain unavailable there in either case. The AWS account defines the token's scope, in place of the organization and workspace.

**5.** Which Opus, Sonnet and Haiku models can a team choose from?

*Answer:* Opus offers `claude-opus-4-8`, `claude-opus-5`, `claude-opus-5-5` and `claude-opus-5-6`. Sonnet offers `claude-sonnet-5`, `claude-sonnet-5-5` and `claude-sonnet-5-6`. Haiku offers `claude-haiku-5-5`.

**6.** Name the remaining six supported models.

*Answer:* They are `claude-fable-5`, `claude-fable-5-1`, `claude-fable-5-2`, `claude-mythos-5`, `claude-mythos-5-1` and `claude-mythos-5-2`.